**Which endpoint creates the evaluator for a Claude Managed Agents outcome? And does it share the working agent's context?**

You don't create it. When you define an outcome in Claude Managed Agents (beta), the harness automatically provisions the evaluator, called the grader, whose job is to check the agent's artifact against your rubric. Your part is sending the `user.define_outcome` event with a description and the rubric.

On the second point, the context is not shared. The grader uses a separate context window from the main agent. That separation exists so the main agent's implementation choices do not influence the evaluation of what it produced.